Why might a company that offers Enterprise Frontier Safeguards (EFS) to customers on Claude Platform see no Safety Cases for requests tagged with a user profile ID? Storage is one explanation to check. Those Safety Cases depend on having a bucket that can receive two kinds of content: the Safety Cases themselves, and readable copies of prompts and responses, which EFS calls Transcripts. Lacking such a bucket, the company receives none for those requests.